A QA tester at a ticketing startup is writing a checklist of every moment the support page should react to during a shared Zoom session, and she needs the complete list. The Cobrowse SDK API reference in the partner-built Zoom plugin for Claude documents five events: `sessionStarted`, `agentJoined`, `agentLeft`, `sessionEnded` and `error`.

Code subscribes to each Zoom Cobrowse SDK event the same way, by passing the event name and a callback function to `cobrowse.on`, where `cobrowse` is the object from `new ZoomCobrowse(config)`:

```javascript
cobrowse.on('agentLeft', (agent) => {
  // Agent disconnected
});
```

Her checklist therefore has five rows: two for the session starting and ending, two for the agent joining and leaving, and one for errors.